**Code sessions inside Windows Subsystem for Linux**

A data engineer codes on a Windows laptop but keeps her projects in a Linux distribution under Windows Subsystem for Linux (WSL). Her company's proxy inspects encrypted traffic, and her Claude Desktop on 3P Code sessions in WSL can't connect.

In Claude Desktop 20.24353.0 or later, the agent (the Claude Code engine running the session) in WSL uses the pinned proxy key, `egressProxyUrl` or `egressProxyPacUrl`, if one is set in managed configuration. There are two exceptions: the WSL distribution has a proxy setting of its own, or the pinned proxy is at a loopback address, such as `http://127.0.0.1:<port>`.

She confirms the app version, looks for an old proxy setting inside the distribution, and asks IT whether the pinned address is loopback. Because the proxy intercepts TLS, she also installs its root certificate in the WSL distribution itself.